A finance controller at an ad agency already receives invoices from Anthropic for the agency's Claude Platform organization. The creative team now wants to use OpenArt, an AI video agent platform powered by Claude, and he asks whether the Claude usage there can be billed by Anthropic too.

It can, through linked billing, which OpenArt supports as a beta feature. One condition applies: Anthropic must bill the customer's Claude Platform organization directly. The agency meets that condition, so it can link its organization in OpenArt. Once the link is made, Anthropic bills the agency for the Claude usage in OpenArt. Linked billing concerns the Claude usage only, and any subscription that OpenArt charges is billed separately.